**Will a giant search result get lost?**

An archivist's agent runs a text search over decades of digitized newspapers, and a common surname matches an enormous number of lines. The developer considers splitting each search into small pieces by hand so that nothing goes missing.

Claude Managed Agents (beta) already handles oversized results. When a tool output exceeds 100,000 characters, about 25,000 tokens, it is automatically written to a file in the sandbox, where the agent's files live. The model then receives a truncated preview together with the file path, and it can read the full content from there. The toolset `agent_toolset_20260401` includes `read`, which reads a file from the sandbox filesystem. A shortened result in the session therefore means the output was saved to a file, and the lines beyond the preview are still available.